**How Claude Desktop on 3P locates the `aws` executable**

By default, Claude Desktop on 3P, the app's third-party inference deployment, searches PATH for the `aws` executable in an Amazon Bedrock setup. An administrator who wants to point the app at a particular location instead can supply that location as a string, and it must be an absolute path. The setting appears as **AWS CLI path**, and its key, supported since version 1.13576.0, is `inferenceBedrockAwsCliPath`.